`high` is the default effort level on Claude Fable 5.2, and `medium` is the default on Claude Opus 5.5. Effort governs how deeply the model thinks. A request with no `effort` value still succeeds after migrating from Claude Opus 5.5, but it runs one level above where it ran before. Three follow-ups come with the move: give `effort` an explicit value, repeat the effort sweep (the comparison of effort levels) on your own evals, and establish new baselines for cost and latency.